**Write the 404 recovery as a routine, not a one-off**

Recovering once does not settle the matter for async tools on Claude Messages API message threads (beta header `message-threads-2026-08-12`). A replacement thread is as short-lived as the first, and on some threads every request bringing a later result meets `thread_not_found` again. Each time, the remedy is identical: take your own copy of the conversation, add the result the continue request couldn't deliver, and send everything with `"thread": {"type": "create"}`. That step is called a replay.